Scripts, programs and subprocesses launched by a command stay under the same restrictions as the command that Claude Code ran directly. Anthropic enforces these limits in the operating system itself, using primitives such as bubblewrap on Linux and seatbelt on macOS. That design, described in Anthropic's article of October 8, 2025, underlies the sandboxed bash tool in Claude Code, which lets Claude run commands within boundaries the user defines.